Workflows and agents suit different kinds of work on the Claude API. Workflows, which are predefined series of calls to Claude, fit well-defined processes and provide the reliability and predictability that most production applications need. Agents, in which Claude plans how to use a set of basic tools, fit scenarios where exact requirements can't be predetermined, such as unpredictable, varied user requests that require creative problem-solving.